**Improving when and how an agent calls your custom tools**

The more context Claude has about a custom tool in Claude Managed Agents (beta), the better it can determine when and how to call it. Useful context includes the tool's function, the situations that call for it and those that don't, each parameter's meaning and effect, and notable limitations or caveats. Three to four sentences is the target length, with complex tools needing more. All of this goes in the tool's `description`, which outweighs every other factor in how well the tool performs.